Claude Tag, which lets people work with Claude in their team's channels and threads, is not open to every user in every organization. Some organizations limit it to certain roles. A user who tags Claude Tag and receives an access message in return should take the matter to their admin and ask about it.